**Code review failed**, **Code review timed out** and **Code review declined** are three titles of the **Claude Code Review** check run in Claude Code's Code Review feature, and they describe different outcomes. The first two mean the review didn't finish. **Code review declined** means the review didn't run. For a declined review, read the check run's summary and see whether it names a budget or a spend limit.